Wanting a chart of last month's object counts, an analyst for a food-truck locator app opens the `inventory/` prefix of the bucket that stores Claude safety data. Only about two weeks of reports are there.

That's the configured retention. In customer-owned storage on Amazon S3, a feature of Enterprise Frontier Safeguards (EFS, in beta), the setup file turns on daily S3 Inventory reports, and a lifecycle rule expires them after 14 days.

Reports for `slab/` and `media/` arrive under `inventory/` in the same bucket. Two further reports cover the same prefixes under `safeguards-data/` and land in `safeguards-data/inventory/`. Amazon S3 delivers them all, which the bucket policy permits.